"Which copy of the config do I edit, and when?" asks a systems administrator who is about to move a museum's catalog-description agent to a newer release. She has the running release's files in one folder and the new release's files in another, plus a list of extra chores that her customized setup requires.

Self-hosted Claude Managed Agents has a default answer for this extra upgrade work, which only some setups need. Do it while the old release is still running, and change settings only in the new release's files. So she completes her chores before stopping anything and leaves the old folder untouched.

The default holds unless a particular special case says otherwise. One exception: when leaving PgBouncer's transaction mode for a direct database connection, both releases' files change so that a rollback connects directly too.